**Q: Python snippet for a Claude Managed Agents agent with dynamic workflows turned on?**

This one creates a contract reviewer on `claude-opus-5-6` with the Python SDK (Managed Agents is in beta):

```python
agent = client.beta.agents.create(
    name="Contract Reviewer",
    model="claude-opus-5-6",
    system="You review contracts. When you're asked to review more than a few contracts, start a workflow run that reads them in parallel and combines the findings. Review one or two contracts yourself, without a run.",
    tools=[
        {
            "type": "agent_toolset_20260401",
            "configs": [
                {"name": "web_search", "enabled": False},
                {"name": "web_fetch", "enabled": False},
            ],
        },
    ],
    multiagent={"type": "multiagent_20261001", "workflows": {"type": "enabled"}},
)
```

The `multiagent` argument lets the agent write workflows, programs that run many agents in the background. The system prompt separates large jobs, which call for a run, from small ones that the agent handles alone. Web search and web fetch are switched off in `configs` because contract review has no use for the web. The `multiagent_20261001` type isn't available on Amazon Bedrock.